**`api`, `httpx2` and `httpx2.RequestError` in the room-booking MCP example**

Claude Academy's room-booking MCP server, written with version 2 of the MCP Python SDK, uses three names inside its `find_available_rooms` tool. `api` is the tool's connection to the company's booking API. `httpx2` is the library that supplies that connection. `httpx2.RequestError` is the exception the tool catches for the case where no response came back from the booking API.

```python
try:
    rooms = await api.get("/rooms")  # call the booking API
except httpx2.RequestError:  # no response arrived
    raise ToolError(
        "The booking API isn't responding. "
        "Tell the staff member to try again later."
    )
```